An open-source maintainer, Arjun, had Cowork in Claude Desktop install his library's dependencies and scan them for known vulnerabilities, which went fine. He then asked Claude to release the new version to npm, and the request was refused.

Claude Desktop v5.11492.0 (2026-11-12) restricted what the commands Claude runs in Cowork can do on three package registries: `registry.npmjs.org`, `registry.yarnpkg.com` and `crates.io`. Downloads and `npm audit` still work. Publish, login and other requests are refused.

Two cases were not affected: tasks whose Domain allowlist is "All domains", and third-party deployments. Arjun's task was in neither group, so he can use it to download packages and run `npm audit`, but not to log in to or publish on those registries.